**Inviting a colleague from a sister company**

A hotel group runs each brand as its own Claude organization under one parent. Noor, a revenue analyst at one brand, exports screenshots of her artifact because she cannot invite a counterpart at another brand by email. One organization setting covers this case: it allows email invitations to an artifact for people in other organizations under the same parent organization.

Her administrator can see its history in the Claude Compliance API by calling `GET /v1/compliance/activities` and reading the `updates` array of `ClaudeOrganizationSettingsUpdated` activities for this entry:

```json
{
  "type": "artifact_parent_organization_invites_enabled",
  "previous_value": null,
  "current_value": true
}
```

A null `previous_value` means the setting had not been set for the organization, so it was off immediately before this change. The setting concerns organizations that share Noor's parent organization.